Handing an agent a token with sweeping access to your GitHub account is something to avoid in Claude Managed Agents (beta). A fine-grained personal access token with only the permissions the job requires is the recommended choice. An agent that reads or files issues can run with `public_repo`, unless the repository is private, in which case it needs `repo`. Opening pull requests and cloning a private repository each call for `repo`.